Zero Data Retention (ZDR), when an organization has it enabled for Claude Code, makes Claude in Chrome unavailable in Claude Code. The browser integration stays off even if an Owner turned it on in **Organization settings > Claude in Chrome**, and even if you pass the `--chrome` flag. Running `/chrome` in this situation reports `Claude in Chrome is disabled by your organization's policy`. The extension remains usable outside Claude Code where your organization allows it.